Channels is a Claude Code feature that pushes events into a session. The events can come from chat apps such as Telegram or Discord, or from your own server. Claude runs on your machine in the CLI. Setting it up means installing a channel plugin or building a channel of your own.